An IT coordinator at an online education business reads Anthropic's claude.com changelog each week and forwards new entries to the colleagues they concern. One entry is about recording when Anthropic staff read a customer's stored content, and she has to decide who should receive it and which kind of account it applies to.

The entry, titled "Access Transparency is now available", carries labels that settle both questions. Under Department it lists Security and Legal, and under Account type it lists API. Access Transparency records an event when Anthropic personnel read retained Claude Messages API and Claude Code content, and eligible organizations can request it.

Following those labels, she sends the entry to the security lead and the legal team, and she notes in her message that Anthropic lists it for the API account type.